`TRIAGE_REPORT.md` is the one-page report written by the scheduled agent in the Sentry triage Managed Agents quickstart (`managed-agents/sentry` in anthropics/claude-quickstarts). The agent writes it to `/mnt/session/outputs/`, so it lands among the session's files and does not arrive in anyone's inbox. For delivery, the quickstart's production notes describe three steps: register a `session.status_idled` webhook, download the report, and post it to Slack.